**Tools as Python Functions in the MCP Python SDK**

A Model Context Protocol (MCP) server offers tools, and each tool needs a specification that Claude can read: a name, a description and a JSON schema of its arguments. Writing such schemas by hand is complex. The official MCP Python SDK removes that work. You write an ordinary function, annotate it, and the SDK generates the schema automatically.

This example uses version 1 of the SDK, where the server class is `FastMCP`:

```python
from mcp.server.fastmcp import FastMCP
from pydantic import Field

mcp = FastMCP("DocumentMCP", log_level="ERROR")
docs = {"plan.md": "The plan outlines the steps for the project's implementation."}

@mcp.tool(
    name="read_doc_contents",
    description="Read the contents of a document and return it as a string."
)
def read_document(
    doc_id: str = Field(description="Id of the document to read")
):
    if doc_id not in docs:
        raise ValueError(f"Doc with id {doc_id} not found")

    return docs[doc_id]
```

Four parts of the definition each do a separate job.

The `@mcp.tool` decorator supplies the tool's name and description. It also registers the tool automatically, so the server needs no separate registration step.

The function's parameters become the tool's required arguments. Here the only one is `doc_id`.

Type hints, such as `str` on `doc_id`, provide automatic validation.

`Field`, a class from the Pydantic library, attaches a description to an argument. These descriptions are there to help Claude understand what each parameter expects.

The name in the decorator does not have to match the name after `def`. In this server the Python function is `read_document`, while the tool is published as `read_doc_contents`.